**My approval tool, passed to Claude Code through `--permission-prompt-tool`, returns `allow`, yet one MCP tool call still gets denied. I thought the prompt tool could approve anything. Is this a bug?**

Check whether the denied MCP tool is marked as requiring user interaction. The `--permission-prompt-tool` flag names an MCP tool that handles permission prompts in non-interactive mode, but that tool has no power to approve an MCP tool carrying this mark. When it answers `allow` for one, Claude Code turns the result into a deny. If the tool is marked that way, what you're seeing is expected behavior. The restriction needs Claude Code v2.1.199 or later.